The curriculum-terminology check in the `k12-lesson-differentiation` skill applies when Illustrative Mathematics (IM) has not been confirmed as the teacher's curriculum. Before proceeding, Claude is to scan its working notes and remove any mention of "Illustrative Mathematics," "IM," any MLR name (MLR 1–8), "Compare and Connect," "Stronger and Clearer Each Time," or any IM lesson or activity title. A teacher who has not confirmed IM must not receive IM-specific terminology in any tier document, the teacher plan or chat. The skill notes that this is the same rule as the Copyright guardrail in its SKILL.md.